**Q: If I ask policy-diff to skip a section of one of our policies, it'll refuse, won't it? Seems like the sort of thing a compliance tool would block.**

It isn't designed to refuse. The policy-diff skill in Anthropic's regulatory-legal plugin tells Claude to honor a request to exclude a policy section, requirement or category, because the user owns the scope. The condition is disclosure. Claude must place a permanent banner above the header and carry it to every downstream artifact:

```
⚠️ SCOPE LIMITATION: Section [X] excluded at user request. This diff does not reflect the full policy. Gaps in the excluded area are NOT identified.
```

So the exclusion goes through, and anyone reading the diff or a document built from it sees that it was made.